**Q: I'm new to Claude Approvals. Can a rule just be a list of paths, or does it need more than that?**

A: It needs more. Every rule in `.claude/approvals.yml`, the file that tells Claude Approvals who has to approve a pull request, has three ingredients. `purpose` is one line of text saying why the rule exists. `paths` is a list of patterns for the changed files the rule matches. Finally, the rule needs at least one of `verdict` (what Claude does and who has to approve), `advisory` (classifiers to run without a rule depending on their answers), or `findings` (who may close a classifier's finding).

```yaml
  - purpose: "Infrastructure changes take two people."
    paths: ["infra/**"]
    verdict: { claude: comments, seats: 2 }
```

Put double quotes around the purpose and around each pattern.